To silence a red squiggle, the developer of a greeting-card generator has been casting Claude's reply to `any` before reading `content[0].text`. The cast hides a real property of the Claude API TypeScript SDK's types.

`response.content` has the type `ContentBlock[]`. `ContentBlock` is a discriminated union, meaning a set of block shapes told apart by their `.type` field. TypeScript reports an error on `content[0].text` until the code has established that the block is a text block. Checking `.type` first narrows the union and makes `.text` available without any cast:

```typescript
const response = await client.messages.create({
  model: "claude-opus-5-6",
  max_tokens: 16000,
  messages: [{ role: "user", content: "Write a short birthday verse." }],
});

for (const block of response.content) {
  if (block.type === "text") {
    console.log(block.text);
  }
}
```

The loop prints every text block in the reply and skips blocks of any other type.